An agent that makes a single tool call per turn, even though several calls don't depend on each other, is showing a known behavior of Claude Fable 5.1 on the Claude API. It can appear in computer use, in harnesses built from bash and editor tools, and in custom coding agents. What these loops share is that the task merely implies the next steps, with no explicit list of them. Under that condition Claude Fable 5.1 might spread the calls over separate turns where parallel calls would have worked.